**My understanding is that one Claude Code plugin command can both reference the file a user passes in and run a bundled script on it. Correct?**

Correct. The "Simple Plugin Command" example in the command-development skill of plugin-dev, from Anthropic's claude-plugins-official repository, does exactly this in `commands/analyze.md`. It references the file given as the first argument with `@$1` and runs the plugin's quality checker inline on the same argument:

```markdown
---
description: Analyze code quality using plugin tools
argument-hint: [file-path]
allowed-tools: Bash(node:*), Read
---

Analyze @$1 using plugin's quality checker:

!`node ${CLAUDE_PLUGIN_ROOT}/scripts/quality-check.js $1`
```

`${CLAUDE_PLUGIN_ROOT}` keeps the script path portable. The rest of the prompt asks Claude to review the analysis output and provide a summary of findings, priority issues to address, suggested improvements and an interpretation of the code quality score.